**Finding the bad line among three extra headers**

A platform engineer, Yuki, adds three extra headers to Claude Code's requests through the `ANTHROPIC_CUSTOM_HEADERS` environment variable. She copied them from a wiki page, and now Claude Code prints:

```text
Invalid ANTHROPIC_CUSTOM_HEADERS · Fix the environment variable
```

One header name or value that she set contains a character an HTTP header can't carry, such as a curly quote or a zero-width space, so Claude Code stopped the request before sending it. She expects the message to quote the broken header, but it counts instead. The description identifies the faulty `Name: Value` pair by number, for example `distinct header 2 of 3 parsed from ANTHROPIC_CUSTOM_HEADERS`, and repeats neither the name nor the value, since she chose both.

To fix it, Yuki keeps one `Name: Value` pair per line and rewrites the pair that the message counts, in this example the second one.